On a laptop, the invoice-matching agent at an accounting firm ran fine without anyone choosing a key for its self-hosted Claude Managed Agents server. The team is now moving the server's data to PostgreSQL and wonders whether they can keep skipping that step.

They can't, in most setups. The server API key is `server.api_key`, with the environment variable `CMA_SERVER__API_KEY`, and it has no default. With `store.backend: postgres`, the key is required, unless `auth.refuse_server_api_key` is `true`.

The laptop run worked because it used the `memory` backend. There, a server with no key generates one, saves it in a file, and logs that file's path. For PostgreSQL, the team should supply its own key through `CMA_SERVER__API_KEY`, since credentials never go in the settings file.